To turn on SharedArrayBuffer, JavaScript's shared-memory API, a Zoom Meeting SDK Web app deployed to Vercel sends `Cross-Origin-Opener-Policy: same-origin` and `Cross-Origin-Embedder-Policy: require-corp`. According to Anthropic's knowledge-work-plugins Zoom plugin, Next.js projects return these from an `async headers()` function in `next.config.js` using source `'/(.*)'`. Other projects declare them in `vercel.json`:

```json
{
  "headers": [
    {
      "source": "/(.*)",
      "headers": [
        { "key": "Cross-Origin-Opener-Policy", "value": "same-origin" },
        { "key": "Cross-Origin-Embedder-Policy", "value": "require-corp" }
      ]
    }
  ]
}
```